An IT administrator, Daniel, is reviewing a third-party Model Context Protocol (MCP) server before his design team uses it. The desktop client tells the server about a single project folder, and Daniel assumes the server therefore cannot touch anything else on the disk.

That assumption is wrong. The folder list is MCP Roots, and roots are informational guidance, not an access-control mechanism. They tell a server which directories and files the client regards as relevant, but the protocol does not enforce that the server remains within them. Servers SHOULD respect root boundaries, while clients that expose roots MUST implement proper access controls. Daniel cannot treat the roots list as a sandbox when assessing what the server can reach. The feature is also deprecated as of protocol version `2026-07-28`, and new implementations SHOULD NOT adopt it.